**Q: I'm reading up on how models like Claude process text. What does a tokenizer's "vocabulary" mean, and is there an agreed best size?**

A tokenizer splits text into tokens, which are chunks of text with numerical IDs. Its vocabulary is the set of unique token IDs it can produce. No settled best size exists: choosing the right token size and vocabulary size is still a matter of exploration and research. In practice, most public tokenizers aim for a middle ground of one token per word or subword, where a subword is a piece of a word such as "izer" in "tokenizer." That choice sits between character-sized tokens, which are slow and expensive to process, and whole-word tokens, which require a huge vocabulary.